Each morning at a sailing club, someone copies mooring bookings from a desktop ledger into a harbour website. The club's developer wants Claude to do both halves and asks where the screenshots and page contents end up.

The Claude Messages API has a client-side tool for each half, meaning that Anthropic does not perform the actions. With the computer use tool (`computer` toolset or tool), screenshots and files are captured and stored in the developer's own environment, not by Anthropic. It is eligible for both zero data retention (Legacy ZDR and the beta EFS ZDR) and HIPAA readiness.

With the browser use tool (`browser` toolset), Anthropic does not run browser actions or retain page content beyond standard API handling. It is ZDR eligible but not covered under HIPAA readiness, and requests that include it are not blocked.